A karaoke app writes custom birthday lyrics with three AI helpers on different models: a rhymer, a syllable counter and a tone checker. The founder set a spending limit of "500" and assumed that each helper received that amount separately.

A session budget in Claude Managed Agents (beta) works differently. The amount is in cents, so "500" is $5, and it is a single cap shared by all the session's threads, the separate places where each agent works. The three helpers draw on the same $5 rather than on $5 each.

Each thread's cost is priced at the model that served that thread, so a helper on one model and a helper on another are not charged at one common rate. As the cap is reached, threads pause independently of one another. The founder should size the budget for the whole song and handle each helper's pause separately.